**Allowed websites on a Claude Tag credential**

Allowed websites are a credential's rule in Claude Tag: they identify the destinations the credential matches. When a request from Claude's sandbox goes to a matching destination, Agent Proxy (the network boundary around the sandbox) attaches that credential and forwards the request, without placing the credential in the sandbox. The exception is when an allowed domain takes priority, as one can over a federated connection. A blocked domain that applies to the channel can also stop a request.